**Cogent plus Claude: how fast on zero-days?**

Thirty minutes, according to the Cogent case study on claude.com. That is the response time it reports for zero-day vulnerabilities with Cogent's Claude-based security platform, compared with the days of manual investigation and coordination that the same response used to require. The case study gives a related figure for investigations in general: the average investigation time fell from days to minutes. Both numbers come from that published customer story about Cogent, a cybersecurity startup that builds agents to investigate, prioritize and remediate vulnerabilities for Fortune 1000 enterprises.